# Decision guide: which install method for the Claude Code CLI?

The install methods for the Claude Code terminal CLI differ in platform and in how updates reach you.

| Method | Install | Updates |
|---|---|---|
| Native install (recommended) | One command for your system | Automatic, in the background |
| Homebrew | `brew install --cask claude-code` | Manual, with `brew upgrade` |
| WinGet | `winget install Anthropic.ClaudeCode` | Manual, with `winget upgrade` |

**You want the latest version without upkeep.** Choose the native install. It is the recommended method, and it updates itself in the background.

**You use Homebrew and prefer the stable channel.** Install the `claude-code` cask. It follows the stable release channel, which typically trails by about a week and skips releases with major regressions.

**You use Homebrew and want releases immediately.** Pick the `claude-code@latest` cask. It follows the latest channel and gets each new version as soon as it ships.

Neither cask updates itself. To receive new features and security fixes, run the upgrade command that matches the cask you installed, either `brew upgrade claude-code` or `brew upgrade claude-code@latest`.

**You manage software with WinGet.** The package is `Anthropic.ClaudeCode`. A WinGet installation does not auto-update either, so run this periodically for the latest features and security fixes:

```powershell
winget upgrade Anthropic.ClaudeCode
```

**You prefer a Linux package manager.** Claude Code is also installable with apt, dnf, or apk on Debian, Fedora, RHEL, and Alpine.